**Stricter review for Claude, same pace for people**

Wei's platform team wants two approvers on code that Claude writes from Slack, but engineers object to needing two reviews on their own pull requests. GitHub's built-in two-review setting would cover everyone.

For Claude Tag pull requests alone, the team can require a status check that only Claude's pull requests must pass. Wei's team builds and maintains the check. One design is a GitHub Actions workflow that fails on pull requests authored by `claude[bot]` until two people have approved, and passes on pull requests that people open. On GitHub Enterprise Server, where the organization creates its own GitHub App, the workflow matches that app's `<slug>[bot]` login instead.

Wei makes the check required in a branch protection rule or ruleset on each branch Claude opens pull requests against, and also turns on dismissing stale approvals when new commits are pushed.